**Automatic compaction on `Prompt is too long`**

Automatic compaction in Claude Code, when it runs on a `Prompt is too long` error, normally summarizes your oldest exchanges and keeps the newest. If it can't summarize any whole exchange, a last resort applies: Claude Code keeps your newest prompt word for word and summarizes everything before it, or summarizes the whole conversation when it doesn't end with your prompt. This recovery is skipped when the carried-forward content holds no model reply and under about 1,000 tokens of your text. Before v2.1.269, compaction failed whenever it couldn't summarize a whole exchange, so the session hit the error again on every turn.